**Pull request comments in a Claude Code watch**

Pull request comments can lead Claude to run commands and push during a watch, which is Claude's ongoing work on the pull request after `/ship`'s review or `/steward`. Add only reviewers and bots that you trust. Filtering comments by author isn't a security boundary. Bitbucket and Azure DevOps need extra attention, because on those hosts Claude can act on comments from default and required reviewers even when they have no push access.